A team that wants a defensible baseline for a brand's visibility across several AI assistants can build one from sampled prompts and the responses captured for them. Defining that kind of cross-assistant baseline is the stated purpose of one skill in the Claude marketplace plugin AI Visibility - Automations.app. The plugin's listing on claude.com gives that skill the name ai-visibility-baseline.